Before letting its code-repair agent write four times as much per turn, a language-learning app's engineering manager wants to know whether the bill will also quadruple. The setting is the output cap, and Anthropic priced the move from 16,384 to 64,000 tokens on an internal benchmark of about 130 repository tasks.

Cost per attempt went from $3 to $4 USD for Claude Opus 5.5 at `medium` effort and from $6 to $19 USD for Claude Fable 5.2 at `high`, both at list prices. For Claude Fable 5.1 at its default effort it went from $8 to $13 USD, priced as a customer is billed with a 5-minute prompt cache. The rise depends on the model. Solve rates also climbed (57.6% to 75.6% for Claude Opus 5.5), so the manager should compare the two caps on cost per solved task.